# Lesson: portable schemas for Claude Sonnet 5.6

Structured outputs make a Messages API response follow a JSON schema, and strict tools (`strict: true`) do the same for tool input. Claude Sonnet 5.6 expects both kinds of schema to use standard JSON Schema vocabulary. Most keywords from outside the standard produce a 400 error and have to be deleted.

`nullable` needs a translation rather than a plain deletion, because it carries meaning. This property uses the nonstandard form:

```json
{ "type": "string", "nullable": true }
```

The standard form pairs the original schema with a null branch:

```json
{ "anyOf": [{ "type": "string" }, { "type": "null" }] }
```

An `anyOf` of this kind is a union type. Claude 5.5 and earlier models limit how many optional and union-type parameters a request can use, but those limits don't apply to Claude Sonnet 5.6. Its ceiling on strict tools is also higher: 256 in one request, compared with 20. The remaining JSON Schema limitations are unchanged, so a standard keyword isn't automatically a supported one.

The schema's location in the request matters too. Code written for Claude Sonnet 4.5 or Claude Haiku 4.5 may still pass it through `output_format`. That parameter is deprecated, and Claude Sonnet 5.6 answers it with a 400 error unless the `structured-outputs-2025-11-13` beta header is present. Its value belongs in `output_config.format`, spelled `output_config.format_` in Ruby, `outputConfig.format` in Java and PHP, and `OutputConfig.Format` in C# and Go.

Timing is the last consideration. When a conversation is already under way, altering one of its tool schemas is treated as an edit to earlier turns, even if the change only strips a bad keyword. Claude Sonnet 5.6 returns errors for such edits by default.